# Decision guide: weaken the Claude Code sandbox, exclude a tool, or silence a report?

When the Claude Code sandbox gets in a tool's way, the right setting depends on the platform and on whether the tool needs the access it was refused.

| Situation | Platform | Setting |
| :- | :- | :- |
| Bubblewrap can't mount a fresh `/proc` in an unprivileged Docker container | Linux, WSL2 | `sandbox.enableWeakerNestedSandbox` |
| Go-based tools fail TLS verification with `network.httpProxyPort`, a MITM (man-in-the-middle) proxy, and a custom CA | macOS | `sandbox.enableWeakerNetworkIsolation` |
| The same tools fail TLS verification and no MITM proxy is in use | macOS | `excludedCommands` |
| A command probes a path and is expected to be refused | — | `sandbox.ignoreViolations` |

**Choose `enableWeakerNestedSandbox`** only if the outer container already gives the isolation you need. The inner sandbox bind-mounts the container's existing `/proc`, exposing process information that a fresh mount would hide.

**Choose `enableWeakerNetworkIsolation`** when tools such as `terraform`, `gcloud`, or `gh` must verify certificates behind that proxy. Sandboxed commands can then reach the system TLS trust service, `com.apple.trustd.agent`, which opens a potential data exfiltration path. If there is no MITM proxy, list the failing tools in `excludedCommands` instead.

Both "weaker" keys are Booleans that default to `false`, and each reduces security. They go inside the `sandbox` object in any settings file, with limits on project and local settings:

```json
{
  "sandbox": {
    "enabled": true,
    "enableWeakerNetworkIsolation": true
  }
}
```

**Choose `ignoreViolations`** when the refusal is expected, as with a tool that checks `/etc/hosts` on startup. The sandbox keeps blocking that access, and the denial no longer appears as a violation or in what Claude sees.